**Q: Zoom Video SDK for Linux. How do I get from nothing to a list of participants, and what types come back?**

It takes three steps down the SDK's hierarchy, per the quick reference in the Zoom plugin's video-sdk skill. `CreateZoomVideoSDKObj()` returns the `IZoomVideoSDK*`, which is the SDK singleton. Calling `sdk->getSessionInfo()` on it returns the `IZoomVideoSDKSession*`. The session then offers three user getters: `getMyself()` returns the current user as a single `IZoomVideoSDKUser*`, while `getAllUsers()` and `getRemoteUsers()` each return an `IVideoSDKVector<IZoomVideoSDKUser*>*`. You walk such a vector with `GetCount()` and `GetItem(i)`. The skill's complete example calls `initialize` and `joinSession` before it asks for the session.

```cpp
IZoomVideoSDK* sdk = CreateZoomVideoSDKObj();
sdk->initialize(init_params);
sdk->joinSession(session_context);

IZoomVideoSDKSession* session = sdk->getSessionInfo();
IZoomVideoSDKUser* myself = session->getMyself();
IVideoSDKVector<IZoomVideoSDKUser*>* all = session->getAllUsers();
IVideoSDKVector<IZoomVideoSDKUser*>* remote = session->getRemoteUsers();
```